**How to go from a live site to a cookie banner with the iubenda plugin for Claude**

The iubenda plugin in the Claude marketplace is operated through requests to Claude. The steps below show one way to combine the capabilities that its listing describes.

1. **Identify the services the site uses.** The listing states that iubenda's privacy policy generator works from the services a site actually uses. Pick them from iubenda's catalog of thousands of services, or run the cookie scanner against the live site to find its trackers and third-party services. The plugin's scan tools are `start_scan` and `get_scan`, and its listing tools are `list_sites`, `list_pcp_services` and `list_site_pcp_services`.

2. **Add those services to the policy.** After a scan, add what the scanner found to the policy.

3. **Generate the documents.** Ask for a privacy policy, a cookie policy, and terms and conditions. These can be produced for a website or for an app.

4. **Set up the cookie banner.** The banner gathers cookie consent from visitors. Describe its position, its colors and its consent behavior in plain language. Among the plugin's tools is an update tool named `update_cookie_solution`.

5. **Expect a question before permanent steps.** The listing says that Claude asks before anything final or permanent. Finalizing a policy and deleting a site are the examples it gives.

6. **Revise later.** Whenever the site changes, the documents can be updated through the plugin.